**This one's been bugging the team: Claude Code goes quiet for a bit while thinking, and then the response just cuts off. We use Claude apps gateway behind an ALB. Any ideas?**

That pattern points to the load balancer's idle timeout. On an Amazon Bedrock or Claude Platform on AWS upstream, a gateway older than v2.1.229 sends nothing while the upstream is quiet, for example during extended thinking. By default, the Application Load Balancer (ALB) closes a connection after 60 idle seconds, so the stream drops.

Either fix works. Update the gateway to v2.1.229 or later, or set the ALB attribute `idle_timeout.timeout_seconds` to `3600` with `modify-load-balancer-attributes`. On EKS, use the Ingress annotation:

```
alb.ingress.kubernetes.io/load-balancer-attributes: idle_timeout.timeout_seconds=3600
```